**Q: Our logged request bodies from `BetaRefusalFallbackHandler` used to be full of `\uXXXX` sequences, and now they show literal `<` and `&`. Is that a bug?**

No, it was a deliberate performance change in version 13.19.0 of the Anthropic C# SDK, released 2026-12-09. When the `BetaRefusalFallbackHandler` helper rewrites a request body, it no longer writes `+`, `<`, `>`, `&`, `'`, backticks or most non-ASCII text as `\uXXXX` escapes. The benefit is lower memory use for refusal fallback requests that carry large images and PDFs.

Nothing about the meaning of the JSON changed. Only the textual form differs, so a test comparing raw body strings may need updating, while one comparing parsed JSON sees the same content.